Rosa administers Claude Tag for her company's Slack workspace. A private channel used by the research group leans heavily on Claude, and she wants to cap its spending.

The Claude Code 2.1.286 release notes of September 30, 2026 reported the control she needs. Claude Tag's spend limits page, found in admin settings, gained an Add channel button. With it, an admin can set a spend limit on any channel, private channels included.

Rosa opens admin settings, goes to the spend limits page and clicks Add channel. She identifies the channel by either its channel ID or its Slack link, so a link sent over by someone in the research group is enough for her to set the limit.